**Textbook passage: how the grouping dimension sets the question**

Organizations that pass Claude costs on to departments or clients often find that some work never enters a claude.ai project. Chat and session tags, which label chats and sessions outside projects, let a Usage and Cost Analytics API report count that work along with projects. Such reports are in beta and limited to eligible Claude Enterprise organizations. One base request serves several purposes, depending on how it is grouped and filtered. The examples use `cost_code` as the tag key.

*How much did each value cost?* Grouping by `tags.claude_apps[cost_code]` gives cost per value across projects, chats, and sessions.

*How much of that came from projects?* The tag grouping stays, and `claude_project_id` joins it as a second dimension. Among the rows for a given value, those with a project ID are summed, and the sum is the portion of the value's cost that projects produced.

*Whose usage has no value?* Here the tag grouping is dropped and `actor` takes its place. A `claude_apps` filter with an empty value narrows the data, and its URL form is `tags[claude_apps][cost_code][]=`. A chargeback team uses this version to identify who has usage that isn't assigned to a department.

The second and third questions differ in structure: one adds a dimension to the tag, while the other replaces the tag and adds a filter. Because grouping by `tags.claude_apps` is subject to limits, a developer checks them before adding another dimension or changing the range. All of these reports also inherit the considerations for a report by project tag, which is the report that counts only project tags.